**Weather briefings that a dashboard can read**

A marina's app shows sailors a morning briefing with wind, tide and a go or no-go flag. Its developer ends every prompt with "answer only in JSON" and then uses a regular expression to cut out whatever sits between the braces. The cleanup fails whenever the reply takes a slightly different shape.

The Claude API has a feature for this called JSON outputs, which controls the format of Claude's response by holding it to a JSON schema. On a `messages.create()` call, the schema goes into this parameter:

```
output_config: {format: {...}}
```

`output_config.format` is the canonical API-level parameter. With it set on a supported model such as Claude Sonnet 5.6, a response that finishes normally is valid and parseable. The code should still check `stop_reason` before parsing, because a refusal or a `max_tokens` stop can leave output that doesn't match.